A release manager, Sofia, is steering one large pull request through review with a dozen people watching. Progress notes from PR Steward, the Claude Code agent that fixes GitHub pull requests, crowd that thread, though she likes them everywhere else.

She can mute PR Steward on this pull request alone, so that it keeps working and skips most progress-only comments. Sofia needs write access to the repository. She posts a top-level comment that contains nothing except:

```text
@claude steward mute
```

The command has to be the only text of the comment. PR Steward responds by adding the `claude-pr-steward-muted` label, which Sofia could also have added herself.

When she wants the progress notes back, she either removes that label or comments:

```text
@claude steward unmute
```